A developer at a travel-booking startup operates itinerary agents on self-hosted Claude Managed Agents. She has her mail relay's hostname and login, and she wants alert emails that teammates can click to open the server's console.

Both pieces belong in the server's settings file. A `mail:` block names the SMTP server, the sender, the recipients and the sign-in name. A `console:` block holds the address that the emails link to.

```yaml
mail:
  host: smtp.example.com
  from: cma-server@example.com
  recipients:
    - alerts@example.com
  username: mailer
console:
  url: https://cma.example.com
```

She replaces the example values with her own. Risk detection, the feature that reports new high-risk sessions and paused agents, then sends its emails through that host. The links come from `console.url`, and without it the alerts have no link. The password stays out of this file and is set as `CMA_MAIL__PASSWORD` in the environment.